**Claude Code and GitHub Actions**

Claude Code integrates with GitHub Actions for CI/CD, short for continuous integration and continuous delivery, the automated pipelines that run on a code repository. One use of the Claude Code GitHub Actions integration is automated pull request review. There isn't a turnkey PR reviewer solution yet, but you can take the security review action as a template and customize it for general PR reviews.